**Saving the whole reply after streaming it**

An application that streams Claude's answer to a user in chunks often still needs the entire message afterward, for example to write it to a database or add it to the conversation history. The Python SDK assembles that message, so one request covers both live display and storage:

```python
with client.messages.stream(
    model=model,
    max_tokens=1000,
    messages=messages
) as stream:
    for text in stream.text_stream:
        print(text, end="")

    final_message = stream.get_final_message()
```

The last line, placed after the loop but still within the `with` block, uses `stream.get_final_message()`.